**Q: How long does a Claude API cache entry last if I don't specify anything, and how do I ask for longer?**

The default TTL (time to live) is 5 minutes. You get it by writing the breakpoint, the marker that ends a cached prefix, with only a `type`:

```json
"cache_control": {"type": "ephemeral"}
```

To get a 1-hour TTL, keep the same `type` and add a `ttl` field:

```json
"cache_control": {"type": "ephemeral", "ttl": "1h"}
```

On a system text block, the longer form looks like this:

```json
"system": [
  {"type": "text", "text": "<large shared prompt>", "cache_control": {"type": "ephemeral", "ttl": "1h"}}
]
```

The longer lifetime costs more to write: 2× the base input price, compared with 1.25× for the 5-minute TTL.